**`allow` and `ask` as values of `evaluated_permission`**

`evaluated_permission` arrives on the `agent.custom_tool_use` event, which Claude Managed Agents emits when an agent calls a tool that your application runs. With `allow`, the client may execute the call. With `ask`, the client first sends a `user.tool_confirmation` and executes the call only if that answer was an approval. One platform condition applies: on Amazon Bedrock and on a self-hosted Claude Managed Agents server, the events lack this field unless `permission_policy` is set on at least one custom tool of the agent.